**Troubleshooting: server won't start or risk detection fails**

These entries apply to risk detection, the session-review feature of self-hosted Claude Managed Agents.

*The server stopped starting after I set `risk_detection.serve: true`.* An explicit `true` blocks startup in three situations. Look for each one:

- `retention_age` is shorter than `672h`.
- A `mail` section exists, and just one of `mail.username` and the password has been set.
- The server is set up for several tenants.

*The server stopped starting after I emptied `mail.recipients`.* An empty recipient list prevents startup. To end all email, delete the whole `mail` section. To end email for one person, an administrator removes that address from `mail.recipients` and applies the change. The emails in question go out when a daily check finds new high-risk sessions and when risk detection pauses an agent.

*The Risk detection page is visible, but checks fail immediately.* Look at `inference.provider`. With the value `gateway`, the page appears and every check fails this way.

*The feature isn't offered.* It is not available with your own authorization service, on a server set up for several tenants, or on one set up to reject calls that have no workspace.

*I use Claude Models on Google Cloud (Google managed) or Microsoft Foundry.* On Google Cloud, confirm that `publishers/anthropic/models/claude-haiku-5-5:structured_outputs` is allowed in the `constraints/vertexai.allowedPartnerModelFeatures` organization policy. On Foundry, compare the deployment's name with the model ID, and map the model ID if the two differ.